**Questions and answers: the Lattice plugin for Claude**

*What is it?*
Lattice is a plugin on the Claude marketplace. Its listing opens with the line "Lattice, wherever you work." The connection it describes is called Lattice MCP.

*What does Lattice MCP bring into Claude?*
It connects the context of performance management into Claude. The listing's examples of that context are meetings, feedback, goals and updates.

*What does Lattice say about access to data?*
Lattice states that the connection "brings Lattice data into the flow of work, grounded in the same permissions customers already trust." This is Lattice's own description, given in its marketplace listing.

*How many tools does the plugin list?*
There are 20. Going by their names, they concern employees and departments, reviews, updates, feedback, goals, grow competencies and one-on-ones.

*Which tools concern people and the organization?*
Five names fall in this group, and they are the first five in the list: `whoami`, `find-employees`, `find-reports`, `find-ancestors` and `list-departments`. Three of them begin with `find`, one begins with `list`, and `whoami` stands alone as a single word.

*What do the other 15 tools cover?*
Their names point to reviews, updates, feedback, goals, grow competencies and one-on-ones.

*How is the plugin added?*
The marketplace listing has an "Add to Claude" link, which opens in a new tab.